Checkout in a food-delivery app sometimes stalls, and the on-call engineer suspects the step where Claude suggests substitutions for sold-out items. Her dashboards cover the app's own services but say little about the Claude call.

OpenTelemetry tracing lets her see each Claude request inside the application's own traces. A trace is the full record of a request, and a span is one step in it. Three partner platforms that can receive these traces are Datadog (AI-powered observability and security), Dynatrace (observability built for the age of AI), and New Relic (an intelligent observability platform). If her dashboards live in one of them, traces can go there over the OpenTelemetry Protocol (OTLP).

She registers a tracer provider for Anthropic SDK tracing, and an Admin adds a destination in the Claude Console or Admin API for API tracing. With both, SDK and API spans share one trace.